**We never hit the 100-group cap on the Claude Enterprise reports. Anything else the newer analytics API can do that they can't?**

Four things. The Usage and Cost Analytics API (beta; `/analytics/usage` and `/analytics/cost`) lets you group by `actor` or `actor_type`, meaning the identity behind a request or its kind, together with other dimensions, on usage and cost alike. It can rank rows by a metric you choose across the whole date range, or order them by time bucket. One integration serves Claude Console organizations as well as Claude Enterprise ones. It also breaks usage and cost down by claude.ai project and project tag, provided your organization has access to project tags.

If none of these matter to you, the legacy report endpoints remain supported.